**Grouping the case table by tag**

*My eval cases carry multiple tags each. On the extra results page for my Claude API hillclimb, which tag do I group by, and must the table also sort?*

Group by the first one, `tags[0]`, and show a mean for each group. Sorting is the alternative: the per-case table is either sortable or grouped that way, so one of the two is enough. Whichever you pick, the table has a single row per case, with every variant's score lined up side by side and rises and falls marked. Take the per-case scores from `trajectory/scores.tsv`, which the report builder writes, so the page agrees with `report.html`. Colour or bold only the changes that clear noise.